**List Project Tag Keys endpoint (Claude Admin API)**

List Project Tag Keys is an endpoint of the Claude Admin API, called as `GET /v1/organizations/apps/project_tag_keys`. It returns the organization's project tag keys, which are the names that appear in a project's `tags`. The results are ordered newest first, so the most recently created key is at the top of the list. The endpoint belongs to the Admin API for project tags, which is in beta for eligible Claude Enterprise organizations and requires the header `anthropic-beta: ce-project-tags-2026-10-09` on every request.